`client.files()` in the Anthropic Java SDK has four Claude Files API methods in addition to `upload`: `.list()`, `.delete(String fileId)`, `.download(String fileId)` and `.retrieveMetadata(String fileId)`. The last three each act on one file, identified by a `String` file ID. All are called with no beta header on SDK 2.56.0 or later. In this snippet `meta` is the `FileMetadata` from an upload:

```java
client.files().list();
client.files().retrieveMetadata(meta.id());
client.files().delete(meta.id());
```